Claude Managed Agents (beta) supports twenty models, grouped here by family:

- Fable: `claude-fable-5-2`, `claude-fable-5-1`, `claude-fable-5`
- Mythos: `claude-mythos-5-2`, `claude-mythos-5-1`, `claude-mythos-5`, `claude-mythos-preview`
- Opus: `claude-opus-5-6`, `claude-opus-5-5`, `claude-opus-5`, `claude-opus-4-8`, `claude-opus-4-7`, `claude-opus-4-6`, `claude-opus-4-5-20251101`
- Sonnet: `claude-sonnet-5-6`, `claude-sonnet-5-5`, `claude-sonnet-5`, `claude-sonnet-4-6`
- Haiku: `claude-haiku-5-5`, `claude-haiku-4-5-20251001`

The model is one part of an agent's definition, alongside its system prompt, tools, MCP servers and skills.